Someone who wants an attorney to review a contract while staying inside Claude can send the contract in, reply to what the attorneys ask about it, and receive a redlined version in the same place. The Claude marketplace lists a connector for this purpose. It comes from the law firm General Legal and is called the General Legal connector.